**Sending a Claude doc to someone outside your company**

A Team or Enterprise member who wants an external partner to see a doc in Claude Docs depends on an organization Owner, who has to allow sharing outside the organization. Enterprise users may also find that they can't invite people by email, since Enterprise plans start with email invitations turned off. Within the organization, the audience for a doc can be chosen individuals, a group, or all members. These are the Claude Docs sharing options for the Team and Enterprise plans.